**`model: null` on a usage row**

`model: null` is how code execution appears on the usage endpoint of Claude's beta Usage and Cost Analytics API. The legacy usage report, `/v1/organizations/usage_report/messages`, didn't include code execution at all, so older code never met such rows. Usage rows also carry two metrics added over the legacy report: `requests`, the request count that it lacked, and `total_tokens`.